**Q: New admin here. We push a managed profile to our devices, and Claude Desktop says no credential is configured for provider "gateway". What did I leave out?**

The configuration that Claude Desktop on third-party (3P) is using lacks `inferenceCredentialKind: "interactive"`. The full message reads:

```
no credential configured for provider "gateway": set inferenceCredentialKind or one of the credential fields
```

The key has to go wherever Claude Desktop gets its configuration. If your managed profile doesn't set `bootstrapUrl`, add `inferenceCredentialKind` with the value `"interactive"` to the profile you push to devices.

Check for `bootstrapUrl` first, because it changes the fix. When the app gets its configuration from a bootstrap server, the key must come back in that server's response, and a copy in the managed profile has no effect.